**Checklist: moving an agent from Claude Haiku 4.5 to a newer model on Amazon Bedrock**

This list is for a tool-calling agent that relies on interleaved thinking, meaning reasoning that Claude does between tool calls.

- [ ] **Record the current setup.** Claude Haiku 4.5 interleaves only with extended thinking, which is deprecated, together with a beta. The Messages API header for that beta is `interleaved-thinking-2025-05-14`. Claude Opus 4.5 is under the same restriction.
- [ ] **Identify the route.** Amazon Bedrock and Amazon Bedrock (bedrock-runtime) each offer interleaved thinking through the Messages API, with separate model lists.
- [ ] **For Amazon Bedrock, choose among these models:** Claude Haiku 5.5; Sonnet 5 or Sonnet 5.5; Opus 4.7, Opus 4.8, Opus 5 or Opus 5.5; Fable 5 or Fable 5.1; Mythos 5 or Mythos 5.1. The single beta entry on this route is Claude Haiku 4.5, with extended thinking.
- [ ] **For Amazon Bedrock (bedrock-runtime), choose among these:** Claude Haiku 5.5; Sonnet 4.6, Sonnet 5, Sonnet 5.5 or Sonnet 5.6; Opus 4.6, Opus 4.7, Opus 4.8, Opus 5, Opus 5.5 or Opus 5.6; Fable 5, Fable 5.1 or Fable 5.2; Mythos 5.1 or Mythos 5.2. Two models are in beta here, Claude Opus 4.5 and Claude Haiku 4.5, again only with extended thinking.
- [ ] **Note a target that fits either route.** Claude Haiku 5.5 has the status Available on both.
- [ ] **Copy the feature's status into the migration notes.** Interleaved thinking is offered on select models, either as available or as a beta. It is eligible for zero data retention, with restrictions that apply to Covered Models, and it is eligible for HIPAA readiness.